# Design note: who decides effort in Code sessions of Claude Desktop on 3P

Code sessions in Claude Desktop on third-party (3P) have two sources of effort settings: the administrator's configuration and Claude Code's own settings. Effort is the amount of thinking Claude puts into a response. The administrator's keys differ in how firmly they hold.

**`defaultModelEffort` yields.** This key sets the level at which the default model starts. In Code, a `CLAUDE_CODE_EFFORT_LEVEL` environment variable or an `effortLevel` value in Claude Code's settings takes priority over it. A developer who has set either one doesn't get the administrator's starting level.

**`maxEffort` holds.** This cap sits on a model's `inferenceModels` entry, and in Code sessions it also limits Claude Code's own effort settings. A `CLAUDE_CODE_EFFORT_LEVEL` variable or the `/effort` command can't lift the model above it. The cap constrains Anthropic's recommendation too: a model whose recommended level is higher than its `maxEffort` starts at the cap.

**`alwaysStartWithDefaultModel` resets new work.** When it is `true`, new chats, tasks and Code sessions begin on the default model at its starting effort level instead of the user's last choice. A switch to another model, or to another effort level on the default model, is limited to the conversation or session in which the user made it.

```json
{
  "inferenceModels": [
    { "name": "claude-sonnet-5", "maxEffort": "high" }
  ],
  "defaultModelEffort": "medium",
  "alwaysStartWithDefaultModel": true
}
```

With this configuration, `medium` is a starting level that Claude Code's settings can override, and `high` is the limit for `claude-sonnet-5`. An administrator who needs an upper bound on effort in Code should use `maxEffort`.